**Which awaits need ConfigureAwait in the C# SDK**

Code in `examples/` or `src/Anthropic.Tests` may use a plain `await` without a review finding, and an `await foreach` is exempt too. Any other `await` in a library project under `src/` of the Anthropic SDK for C# is expected to carry the following, and a reviewer marks its absence as Important:

```csharp
.ConfigureAwait(false)
```

This requirement and its three exclusions are recorded in `REVIEW.md` in the GitHub repository anthropics/anthropic-sdk-csharp.